To get Claude models working in a terminal under an organization's Team or Enterprise subscription, a member checks access, installs the tool, then signs in with the organization's account. Two of these stages can drop away. Team plan members skip the access check, which matters only on Enterprise plans, and anyone who has the tool on their computer already skips the download and installation. Authentication is the final stage, and it completes the connection to Claude Code.